**Cache writes that don't add up**

Amara tunes prompt caching for a research agent on the TypeScript Agent SDK. She wants to see how many tokens are written to the cache with a short lifetime and how many with a long one. She added the two numbers to get a total, and the result sometimes falls below the total the SDK reports.

`ModelUsage`, the per-model statistics in result messages, allows for that gap. The optional `cacheCreationEphemeral5mInputTokens` and `cacheCreationEphemeral1hInputTokens` fields count cache-write tokens with 5-minute and 1-hour lifetimes. The cache-write total is `cacheCreationInputTokens`, which already includes both counts and can exceed their sum.

```typescript
function cacheWrites(u: ModelUsage) {
  return {
    total: u.cacheCreationInputTokens,
    fiveMinute: u.cacheCreationEphemeral5mInputTokens,
    oneHour: u.cacheCreationEphemeral1hInputTokens,
  };
}
```

Amara should read the total directly and never add the two parts to it. The 5-minute and 1-hour fields require Agent SDK v0.3.311 or later.